Teams working on Amazon Bedrock, Claude Platform on AWS, Google Cloud, or Microsoft Foundry, along with developers who call the Claude API, can all reach the model that Anthropic describes as a faster, lower-cost complement to Claude Opus 5.5. That model is Claude Sonnet 5.5, and those five platforms are the ones Anthropic names for its availability in the changelog.